**Question: Where's the save button after I change how often a repo gets reviewed?**

You don't need one. In Claude Code Review, the **Review runs** choice saves as soon as you select it.

To reach the setting as an Owner or Claude Ship admin, open **Organization settings > Claude Ship** on claude.ai, find the repository in the **Repositories** table, click **Edit** on its row, and pick a **Review runs** option.

You can check the result in the table's **Code review** column, which uses shortened labels. **Once after PR creation** appears as Once per PR, **After every push** appears as Every push, and **Manual (@claude review)** appears as Manual.